**Four misconceptions about IP allowlisting on Claude Managed Agents**

IP allowlisting (beta) makes covered endpoints, including those for agents, sessions and vaults, reject requests from unlisted addresses. It suits organizations whose requests come from fixed public IP addresses that they control. For Managed Agents (beta), it works only on the first-party Claude API.

**"It only checks API keys."** On the covered Managed Agents endpoints, requests that carry a Workload Identity Federation access token are checked as well. A leaked key or token becomes much harder to use there.

**"One team can try it alone."** The list governs the entire organization. Any address left off loses access to the covered endpoints and the Claude Console. Gather the outbound public IPv4 and IPv6 addresses or ranges of every network in use, then have an organization admin add all of them before saving. Home and mobile addresses can change without notice.

**"The application servers are the whole list."** Three groups are easily forgotten. Without the servers that send tool results or approvals, sessions waiting for them stay paused. Without self-hosted sandbox workers and the sandboxes they launch, sessions can stay queued or stop making progress. Without the people and scripts that stop an agent, no interrupt from them gets through and the session keeps running.

**"It keeps the agent contained."** The allowlist covers your requests and not the agents. A session in a cloud environment has no address to add, even when a scheduled deployment starts it, and its network still has to be limited. Claude API keys and Claude API access tokens must stay away from the agent, even in a vault.